The `Get`, `Update` and `Remove` methods of `client.Organization.Workspaces.ServiceAccounts` in the Anthropic Go SDK work on one service account within a workspace. They call /v1/organizations/workspaces/{workspace_id}/service_accounts/{service_account_id} with GET, POST and DELETE respectively. Their positional string is `serviceAccountID` rather than the workspace ID. `Get` and `Update` return `*anthropic.ServiceAccountWorkspaceMember`; `Remove` returns `*anthropic.OrganizationWorkspaceServiceAccountRemoveResponse`.

```go
client.Organization.Workspaces.ServiceAccounts.Get(ctx context.Context, serviceAccountID string, query anthropic.OrganizationWorkspaceServiceAccountGetParams) (*anthropic.ServiceAccountWorkspaceMember, error)
client.Organization.Workspaces.ServiceAccounts.Update(ctx context.Context, serviceAccountID string, params anthropic.OrganizationWorkspaceServiceAccountUpdateParams) (*anthropic.ServiceAccountWorkspaceMember, error)
client.Organization.Workspaces.ServiceAccounts.Remove(ctx context.Context, serviceAccountID string, body anthropic.OrganizationWorkspaceServiceAccountRemoveParams) (*anthropic.OrganizationWorkspaceServiceAccountRemoveResponse, error)
```